`international-expansion` is a skill in the employment-legal plugin of Anthropic's claude-for-legal repository, and it begins from one assumption: the company has already decided to expand. In its own words, it is not a "should we expand?" framework. Its subject is implementation planning for international hiring once that decision has been made.